**How do I approve or reject a paused tool call in a Managed Agents session? And for a nightly job with nobody around, can I approve everything?**

When a tool event has `evaluated_permission === "ask"`, send a `user.tool_confirmation` event. Set `tool_use_id` to the paused event's `id` and `result` to `"allow"` or `"deny"`. With the TypeScript SDK's `beta` sessions API:

```typescript
await client.beta.sessions.events.send(session.id, {
  events: [
    {
      type: "user.tool_confirmation",
      tool_use_id: event.id,
      result: (await approve(event)) ? "allow" : "deny",
    },
  ],
});
```

`approve()` is a function you write, not an SDK helper. It can ask a person or apply a rule of your own.

For the nightly job, no: when nobody is watching a Claude Managed Agents run, answer `deny`. Never answer `allow` to every paused call.